Scale tier limits on the Claude API, per minute and for each model or group:

| Models | Requests (RPM) | Input tokens (ITPM) | Output tokens (OTPM) |
| --- | --- | --- | --- |
| Claude Opus 5.6/5.5, Sonnet 5.6/5.5, Haiku 5.5 | 13,000 | 10,000,000 | 2,000,000 |
| Claude Opus 5, Opus 4.x, Sonnet 5, Sonnet 4.6, Haiku 4.5 | 10,000 | 10,000,000 | 2,000,000 |
| Claude Fable 5.2, Fable 5.1/Fable 5 group | 13,000 | 4,000,000 | 800,000 |

The values are maximum allowed usage, not guaranteed minimums.